Before an admin allows a new Claude Tag agent in any federated-access rule, one check comes first: the agent's subject, the identifier carried in its identity token, has to start with `wimse://identity.anthropic.com/org/<your organization ID>/agent/`, with the organization's own ID filled in. When the subject starts with anything else, it stays out of every rule. Claude Tag calls this leading string the organization's **Subject prefix**.